**Measuring cost in an eval of a Claude API application**

An eval is a set of test cases run against an application and scored, usually to compare variants such as two models, prompts or configurations. A pass rate seldom settles that comparison, because the developer's underlying question is what quality can be had at what cost and latency. Each variant's cost and latency therefore belong next to its quality score, with absolute numbers shown first, so that the trade-offs can be read directly.

Cost figures start with token counts. Every result row should store input, output, cache-read and cache-write tokens, taken from the `usage` block of the Claude API response. Estimating tokens from string length is inaccurate enough to flip which variant appears cheaper.

The recorded tokens are then priced using the model that each row actually ran on, cache rates included. One flat assumed rate across all rows is never acceptable, and the price of a cache read differs by model. When an LLM judge (a model that scores outputs) does the grading, its spending is stored apart from the application's, in `judge_model` and `judge_usage`. Blending the two can hide or shrink the gap between variants.

Run order is a further source of distortion. A variant that runs against a warm cache while its rival runs cold gains cost and latency differences that are partly an accident of sequencing. Compare the share of cache-read tokens across variants, and flag any comparison in which the shares differ materially.